# Questions and answers about `/demand-draft`

**What is the command, and what arguments does it take?**
`/demand-draft` runs the demand-draft skill of the litigation-legal plugin in the GitHub repository anthropics/claude-for-legal. The skill drafts demand letters from a completed intake. Its argument hint is `[slug] [--skip-gate] [--version=N]`, where the slug identifies the demand's folder.

**Why might it hold off on writing a letter?**
The skill describes that refusal as the main part of its value. It wants privilege, waiver, admission and settlement-communication posture consciously addressed before any drafting begins. The outcome it aims to prevent is a letter that waives privilege, or amounts to an admission, simply because nobody stopped to check.

**What happens once the draft and checklist are written?**
One step remains. The skill applies a heuristic to assess how material the demand is and offers to create a matter. If the user accepts, it passes the work to the `matter-intake` skill, with fields already populated.

**My team mostly receives demand letters. Should we use it?**
In-house defense practitioners who receive demands more than they send them are directed to a different skill, `demand-received`, which covers the triage of inbound letters.

**Which skills does demand-draft point to, then?**
It names `demand-received` as the alternative for inbound triage and `matter-intake` as the handoff after the user agrees to create a matter. It also uses the docx skill to write the letter as a .docx file.